**Someone joined an email thread about a deal but isn't on the opportunity in Salesforce. Will crm-autopilot just add them?**

No. The `crm-autopilot` skill, part of Anthropic's small-business plugin, tells Claude to propose adding that person and never to add them silently. The rule covers any participant who appears on the email or in the meeting but is missing from the opportunity, which is Salesforce's record of a deal.

In Salesforce, a contact joins an opportunity through the `OpportunityContactRole` object, so that link is what the proposal concerns. To see who is already on a deal, the skill reads the roles as a child subquery:

```sql
SELECT Id, (SELECT ContactId, Role FROM OpportunityContactRoles) FROM Opportunity WHERE Id = ...
```